Scrolling up and down the Claude Console sidebar, an infrastructure engineer at a fleet-maintenance software firm looks for somewhere to plug in a key she created in AWS Key Management Service (KMS). Her firm uses Claude Platform on AWS, Anthropic's platform accessed through AWS.

The place is **Encryption keys**, a section of the Data retention page at `platform.claude.com/data-controls/retention`. The dropdown menu at the top of that page decides what she sees, and the job has two steps:

1. **Register.** With **Organization** selected in the dropdown, the **Encryption keys** section appears. Registering an AWS KMS key there takes the Admin role.
2. **Attach.** Select the workspace (the container that API requests target) from the same dropdown, then select the registered key under **Encryption key**.

This section goes through the AWS gateway, so IAM actions govern her access as well.